The organization default model in Claude Code (Claude Enterprise plans, v2.1.196 or later) is a starting point and doesn't restrict anything. While admins leave override off, these selections all beat it: the `--model` flag, the `ANTHROPIC_MODEL` environment variable, a `model` value in managed settings or passed through `--settings`, and a `model` value in user, project, or local settings, including one saved with `/model`. Limiting choices takes organization model restrictions or `availableModels`.